The endpoints `/v1/agents`, `/v1/sessions` and `/v1/environments` belong to Claude Managed Agents (beta), and their data handling status is "not eligible" on two counts. For zero data retention (ZDR), the one exception is self-hosted Managed Agents under Legacy ZDR; sessions are stateful resources, and a transcript is kept until you delete it. For HIPAA, the ineligibility extends to all Managed Agents sub-features.